**Questions and answers on the Output.ai plugin**

*What is Output.ai, and which product does it extend?*
It is a toolkit for developing workflows, packaged as a plugin for Claude Code. The Claude marketplace lists it with the label "Workflow development tools".

*Does Claude need to be told about the Output SDK at the start of a session?*
The plugin includes a hook called SessionStart for this purpose. Its marketplace listing says that the hook loads Output SDK conventions automatically, "so Claude understands the framework before the first prompt."

*A developer wants a prompt written and the work checked. Which parts of the plugin match those jobs?*
Two of the plugin's specialist agents carry those roles in their names: the prompt writer and the quality reviewer. Output.ai adds 5 such agents in total, and the remaining three are the planner, the builder and the debugger.

*What does the plugin offer for setting up a project's skeleton or handling credentials?*
Those tasks fall under its skills, which are invoked as slash commands. The listing puts their number at 40+ and says that they cover scaffolding and credential management, along with debugging and evaluation.

*How do the parts differ in number?*
The listing states an exact count for the agents (5), a lower bound for the slash-command skills (40+), and a single SessionStart hook.